**I'd like a little icon next to my resource template in MCP clients. I've got an SVG logo. Will that show up everywhere?**

SVG isn't guaranteed. In the Model Context Protocol (MCP) schema version 2026-07-28, a `ResourceTemplate` has an optional `icons` field, a set of sized icons that a client can display in its user interface. Clients that render icons MUST support at least `image/png` and `image/jpeg` (also `image/jpg`). Support for `image/svg+xml`, which is scalable but requires security precautions, and for `image/webp` is only a SHOULD. A PNG or JPEG therefore works in any client that renders icons at all:

```json
"icons": [
  {
    "src": "https://example.com/folder-icon.png",
    "mimeType": "image/png",
    "sizes": ["48x48"]
  }
]
```